**Q: My AWS Secrets Manager secret is a JSON object with several fields. How do I make Claude Code's self-hosted Agent Proxy send only one of them?**

Add `#<key>` to the entry's `material` value in the proxy's secrets file. The base form is `aws-secretsmanager:<arn-or-name>`, which takes either the secret's ARN or its name in the region that the `AWS_REGION` variable sets. The `#<key>` suffix sends one string field of a secret that contains a JSON object:

```yaml
example-api-token:
  material: aws-secretsmanager:example-api#token
  allowed_hosts: [api.example.com]
```

This entry sends the `token` field of the secret named `example-api`. The proxy reads Secrets Manager itself, so it needs outbound 443 to the region's Secrets Manager endpoint, or a VPC endpoint for it.